Only part of the work of federating SPIFFE workloads with the Claude API is vendor-specific. Once tokens include the `iss` and `iat` claims, configuring Anthropic, using the token and scoping the rule carry over unchanged between implementations. What differs is how the OIDC discovery endpoint is set up and how workloads obtain JWT-SVIDs (signed identity tokens). For those steps of Workload Identity Federation, a team on an issuer other than SPIRE turns to that product's documentation.